The message `no identity issued` marks the most frequent failure when verifying SPIFFE federation with the Claude API. It comes back from `spire-agent api fetch jwt` when that command is launched from a host shell that is not attested. The SPIFFE Workload API attests whichever process makes the call, so the fetch has to come from a context that matches the workload's registration entry in order to receive a JWT-SVID, the signed token later exchanged with Anthropic.